WIF, short for Workload Identity Federation, replaces the interactive `ant auth login` sign-in when a non-interactive workload needs an `org:admin` access token for Claude Platform's Admin API. CI is the typical case. The workload mints its token through WIF instead of logging in. An `org:admin` token is the only credential that the Admin API's service-account, federation-issuer and federation-rule endpoints accept, and by default it is also required for sensitive actions in a Claude Console organization.